The **Policy for new workspaces** on Claude Platform applies to new workspaces and leaves workspaces that already exist unchanged. Setting this organization-wide policy therefore doesn't move older workspaces onto Enterprise Frontier Safeguards (EFS), the beta feature that it belongs to. To change an existing workspace, turn on EFS for that workspace on the Data retention page in the Claude Console.